**If I set memory deletions to `"disabled"` on a self-hosted Managed Agents worker, do new and edited memories stop syncing too? What are the other choices?**

Uploads and downloads continue as usual; the option only governs deleting from the memory store. On the Claude Managed Agents `EnvironmentWorker` it is `memory_sync_deletions` (Python), `memorySyncDeletions` (TypeScript) or `MemorySyncDeletions` (Go), with three values:

- `"enabled"`, the default, deletes from the store once a later sync confirms that the file is still gone.
- `"log_only"` runs the same checks but only logs what it would delete, which lets you audit before trusting `"enabled"`.
- `"disabled"` never deletes from the store.

Go uses constants: `environments.MemorySyncDeletionsEnabled`, which is the zero value and so applies when the field is unset, `environments.MemorySyncDeletionsLogOnly`, and the matching `Disabled` variant.